In the Python SDK, `client.files.upload` sends a file to the Claude Files API. Its `file` parameter holds the filename, the file opened in binary mode with `"rb"`, and the MIME type, in that order. The returned object's `id` attribute is the `file_id` that later requests use.

```python
uploaded = client.files.upload(
    file=("document.pdf", open("/path/to/document.pdf", "rb"), "application/pdf"),
)
file_id = uploaded.id
print(file_id)
```